"Without waiver of any claims or remedies, whether at law or in equity" is the wording that reserves the sender's rights near the end of the letter. Before it, the recipient is asked to preserve documents, communications and metadata tied to the accused conduct. After it, the signature block carries the approver named in the user's practice profile. Earlier parts set out who did what, where and when, with evidence; list numbered, specific, proportionate demands; and fix a calendar-date deadline with a method of confirmation. All of these requirements come from the `cease-desist` skill in the ip-legal plugin of Anthropic's claude-for-legal repository.